The AWS Console and the Claude Console are alternatives to the Admin API for workspace management on Claude Platform on AWS. In the AWS Console, you can create, update or archive workspaces. The Claude Console supports the same three operations, provided you have the Admin role. Registering and attaching encryption keys is also possible in the Claude Console.